"Example Playground" is the name of the area at the bottom of each lesson in Anthropic's Prompt Engineering Interactive Tutorial, a course in the anthropics/courses GitHub repository. In it, learners are free to experiment with the examples from that lesson and see for themselves how changing a prompt can change Claude's responses. The tutorial also links to an answer key, which is a Google spreadsheet.